A platform engineer at a logistics company built a Claude Code plugin that holds the team's infrastructure conventions. Almost nobody installs it, so she posts reminders in chat and hopes they reach people on the day they need it.

Plugin relevance in Claude Code fits this problem. Claude Code can suggest installing a plugin from an organization's marketplace when a user's session matches signals defined for that plugin. A signal is a pattern tested against the current session, such as the working directory, files Claude has read, or commands Claude has run.

She defines the signals by adding a `relevance` block to the plugin's entry in the marketplace's `marketplace.json`. An administrator must also allowlist the marketplace in managed settings, because terminal users see no suggestions from a marketplace until then. Once both are in place, a colleague who lacks the plugin is told about it when the work matches.